**Render sites for messages, tools, commands and agents in Claude Code mods**

These render site names let a Claude Code mod change content that Claude Code already draws. The mod uses one as the `component` filter of a `ui.render` hook, as in `{ component: 'ToolUse' }`.

- `UserMessage`, `AssistantMessage`: a message in the transcript.
- `ToolUse`: a tool call's row.
- `ToolResult`: that call's result.
- `ToolGroup`: a collapsed group of calls.
- `CommandOutput`: the row a command printed.
- `AgentRow`: a subagent's or teammate's row in the agent panel.